The skills count in the `Reloaded:` summary that `/reload-plugins` prints in Claude Code was narrower before v2.1.246. In those versions it included only a plugin's `commands/` entries. As a result, a reload could load the skills that a plugin defines in `SKILL.md` files and still report `0 skills`, so that number did not prove the skills had failed to load.